# Decision guide: which filter to use when listing API keys

The Claude API's List API Keys endpoint, `GET /v1/organizations/api_keys`, has five filters, all of them optional query parameters. Start from the question you are trying to answer.

| Question | Parameter | Value |
|---|---|---|
| Which keys are of a certain type? | `key_types[]` | Array of `"legacy_admin"`, `"legacy_workspace"`, `"service_account"`, `"user"` |
| Which keys act as this user or service account? | `principal_ids[]` | Array of ID strings |
| Which keys did this person create? | `created_by_user_id` | A User ID string |
| Which keys are in a certain state? | `status` | `"active"`, `"archived"`, `"expired"` or `"inactive"` |
| Which keys match this Workspace? | `workspace_id` | A Workspace ID string |

**Creator or identity?** The second and third rows answer different questions. `created_by_user_id` looks at who made the key and takes the ID of a User. `principal_ids[]` looks at whom the key acts as, and that can be either a user or a service account.

**Keys that act as neither.** Some keys act as neither a user nor a service account. An empty value for `principal_ids[]` matches exactly those keys.

**Admin keys.** Admin API keys are listed only if you ask for them, so a request that never mentions them leaves them out. The type filter, `key_types[]`, is where you ask.

**One value or several?** The two parameters whose names end in `[]` are arrays. By contrast, `status` takes one of its four values, and `workspace_id` and `created_by_user_id` each take a single string.